A QA team has an agent that clicks through a desktop accounting app and checks each screen. It ran on Claude Opus 5 through the Claude API, and on the first run against `claude-fable-5-2` the request comes back with a 400 error before the agent touches anything.

The agent declares the earlier computer use tool, `computer_20251124`. Claude Opus 5 accepts that tool with its beta header. Claude Fable 5.2 and Claude Mythos 5.2 return a 400 error for it on every platform except Amazon Bedrock, and the Claude API is not the exception.

To get the agent running again, the team declares the computer use toolset, `computer_toolset_20260801`, in place of `computer_20251124`. Swapping the name is only half of the work: the agent loop, the code that handles the model's tool calls and returns results, also has to be updated for the toolset.